**Q: We archived our Console Claude Code workspace, and now everyone sees "Claude Code has been disabled for your organization." Once it's back on, our spend limits come back too, right?**

They don't. Recovery takes three steps, and the last one exists for exactly that reason:

1. An admin contacts Anthropic support (support.claude.com) to have Claude Code turned back on.
2. When support has done that, users sign in again with the option that creates an API key. The first sign-in that creates a key also produces a new Claude Code workspace, and it lacks the spend limits and settings of the old one.
3. An admin sets spend limits and the other workspace settings again on that new workspace.